Developers who want Claude Managed Agents sessions handled on their own machines can run a prebuilt worker. One option is the command-line worker in the `ant` CLI, and the other is a worker helper from an SDK. Either kind serves an environment of type `self_hosted`. Both the Claude API and Claude Platform on AWS carry Managed Agents with beta status, and the beta header that identifies the feature is `managed-agents-2026-04-01`.